**Q: What on earth is a "mask file"? `claude doctor` on my WSL2 machine lists `.claude/settings.local.json` as one.**

A mask file is a placeholder from Claude Code's sandbox: an empty (0-byte), read-only file sitting at a path where the sandbox denies writes. When such files are left over, `claude doctor` and `/status` list them. In `claude doctor` the first line looks like this:

```text
- Sandbox mask files left behind at write-deny paths: /home/you/project/.claude/settings.local.json
```

You get this warning on Linux and WSL2, when sandboxing is enabled and filesystem isolation is on. Before removing a listed file, quit every session that can write there and let leftover commands finish, since a placeholder still in use is part of a sandbox's write protection.